Microsoft Foundry deployments hosted on Anthropic get their Verification Portal enrollment links from outside Foundry. An enrollment link lets an end customer link their user profile to their own Anthropic organization, and the endpoint that creates it, `POST /v1/user_profiles/{id}/action_urls`, is not available on Microsoft Foundry. Make the call from the Claude API organization that created the user profile in question.